**Q: Every time I start Claude Code I retype the same notes about our test command and naming style. Can it just know these things?**

Yes, put them in a `CLAUDE.md` file. It is a markdown file that Claude Code reads automatically at the start of every session, and it holds your project's conventions, commands and constraints so that you don't have to repeat them. The file can sit in the project root, your home directory or a subfolder.

You don't have to write the first version by hand. Run `/init`, and Claude explores the codebase and generates a starter `CLAUDE.md`. Later, when your test command or style rules change, `/memory` lets you view or edit the `CLAUDE.md` files that are in scope.